**Q: Setting up Claude Code on a few Windows machines and each fails differently: one says a file is in use, one says scripts are disabled, and one just spews text without installing. Help?**

Those are three separate problems with three fixes.

`The process cannot access the file ... because it is being used by another process` is resolved by clearing the downloads folder and retrying the install.

For `running scripts is disabled on this system` or `PSSecurityException`, allow the npm shims to run. Shims are the small launcher scripts that npm creates for a command.

On the machine where the install command prints script text and nothing gets installed, run the complete install command for Claude Code.